`/cost` and the status line's `prompt_cache` field in Claude Code gained a new piece of information in version 2.1.260: a likely cause for prompt-cache misses. Examples of such causes include tool definitions or the system prompt having changed, or being idle past the TTL (time to live). That release also improved `/effort` on Claude Fable 5.1, so that changing effort mid-session no longer invalidates the prompt cache.